Limit checks, fee calculations and reconciliations at an investment firm call for exact results, and they run as deterministic code that the firm can test and audit. Claude is the author of both that code and its tests, and when the code flags something, Claude explains it. This division of work is the control titled "Exact calculations run as code" in "The AI investment firm," a guide published by Anthropic.